No public RSS feed could be found, as of May 2026, for the press pages of six state Attorneys General (Massachusetts, Virginia, Connecticut, Colorado, Illinois and New York) or for NYDFS, New York's Department of Financial Services. All seven are listed as HTML pages. Scraping is feasible for the New York Attorney General, whose month-by-month archive at `ag.ny.gov/press-releases-for-month` has enough structure for it. The warnings come from the Regulatory Source Catalog that supports the reg-feed-watcher skill in the regulatory-legal plugin of Anthropic's claude-for-legal repository.